**Q: Quick compatibility check before rollout: we rely on batch processing and context editing. Does either clash with Claude's advisor tool?**

Batch processing is supported with the advisor tool (beta), which lets an executor model consult a stronger advisor model, and `usage.iterations` is reported for each item.

Context editing needs care in two places. `clear_tool_uses` is not fully compatible with advisor tool blocks. `clear_thinking` with any `keep` value besides `"all"` shifts the transcript quoted to the advisor each turn, which causes advisor-side cache misses. That raises cost and leaves advice quality unchanged. With thinking on and no explicit `clear_thinking` setting, Opus models before Claude Opus 4.5, Sonnet models before Claude Sonnet 4.6, and Haiku models through Claude Haiku 4.5 default to `keep: {type: "thinking_turns", value: 1}`, which triggers the misses. Set `keep: "all"` to keep the advisor's cache stable.